**Environment key rotation for your own workers, in order**

Rotation of an environment key that you created for self-hosted Claude Managed Agents workers has three ordered steps:

1. Create a new key for the same environment with `cma-server-admin mint-key`.
2. For each process that polls, set the new key as `ANTHROPIC_ENVIRONMENT_KEY` and restart the process.
3. Revoke the old key, but only when no worker uses it anymore.

Revoking early has a cost. A worker still on the revoked key gets a `401` error and gives up the session that it was serving.